Leaving a trial does not remove a participant from its analyses: the person remains in the intent-to-treat (ITT) population, and the data gathered before withdrawal are analyzed. No replacement is enrolled unless the protocol says otherwise. The specific reason for leaving goes into the eCRF (electronic case report form), and a safety follow-up visit is encouraged. This handling of withdrawn participants is what the clinical-trial-protocol skill, part of Anthropic's GitHub repository anthropics/healthcare, has Claude write into protocol subsection 7.2.